**Q: Our SSH hosts use Kerberos sign-in. I was told Code sessions in Claude Desktop can only use the app's own SSH client. True?**

Not for third-party (3P) deployments on Claude Desktop v1.52386.0 (2026-09-10) or later. That release added `sshTransport` (beta), which picks the SSH engine that carries Code sessions:

- `system-openssh` runs the OpenSSH `ssh` program on the device, so connections can use your organization's SSH setup, such as Kerberos sign-in, including on Windows.
- `builtin` uses the app's built-in SSH library.
- `auto`, or leaving it unset, keeps the build's default.

For Kerberos, choose `system-openssh`. The default later changed: v2.110.0 (2026-09-15) made Code sessions on macOS and Linux run through OpenSSH by default, with `builtin` available to keep the app's library.